A senior litigator at an energy company manages many disputes at once, most of them run by outside firms. Before letting an assistant review incoming letters, he asks whether it will start opening new case files on its own whenever a letter looks serious.

Under the `demand-received` skill it is not meant to. The skill belongs to the litigation-legal plugin in Anthropic's claude-for-legal repository and triages inbound demand letters, and making the matter-creation call is on its list of things it does not do. It surfaces a recommendation, and the user decides.

In practice, the triage document's portfolio cross-check recommends one of these routes: new matter, add to existing, link via `related_matters`, or standalone inbound. If the litigator confirms that he wants a new matter, the skill tells Claude to hand off to `/matter-intake` with details pre-populated.